**Show me a follow-up turn on a Claude message thread, hand-rolled in Python.**

A follow-up in the message threads beta is a continue request. Here `previous` is the last response you received on the thread:

```python
reply = client.beta.messages.create(
    model="claude-opus-5-6",
    max_tokens=1024,
    messages=[{"role": "user", "content": "And the return trip?"}],
    thread={"type": "continue", "previous_message_id": previous.id},
    betas=["message-threads-2026-08-12"],
)
```

`messages` holds only what was added since that response. Both `system` and `tools` are absent: the thread retains the values from the create request, and sending either one on a continue request, even as `null`, returns a 400 error. The value of `previous_message_id` moves forward every turn, so the turn after this one uses `reply.id`.